Living-suite upkeep and strong-model review are two maintenance practices for an eval, the set of test cases and graders used to compare models, prompts or configurations on the Claude API. The first keeps the eval current: new production failure modes become cases, saturated items are hardened, and the judge is re-calibrated when it drifts. The second periodically has a strong model read the cases, the rubric and a few graded transcripts, then asks where a reasonable person would disagree with a label. Both are worth adopting regardless of what an audit of the eval found.